**Extended thinking beyond the budget**

Extended thinking on the Claude API involves five rule areas, and budgets and model support are only two of them. The remaining three are interleaving, turn structure and caching. Turn structure refers to how a turn is organized when the feature is used. A developer who has confirmed the model and satisfied the budget rules has therefore covered part of the feature, and still needs to account for how it interleaves, how its turns are built and how it behaves with caching.